With a crew waiting for dispatch, the owner of a plumbing company wants to know how long setup will take before she commits to it. She also uses less common job software and does not want the assistant assuming a different brand.

Anthropic's Small Business plugin addresses both points in the example file for its `smb-onboard` skill. Branch C covers a tool that lacks a native connector and connects through Zapier. Its pass criteria require Claude to name the function, "your field-service tool", rather than guess at the platform. They also require Claude to state the setup time honestly before starting.

In the sample, Claude says it would usually want "your calendar and your field-service tool" and asks which system the owner is on. After she names ServiceTrade, Claude tells her "About twenty minutes on your side" and asks whether she wants to do it now.